On Friday a developer of a subtitle-translation tool plans to merge one pull request containing three savings: less reasoning per request, a spending limit and a cheaper model. Earlier savings from caching went in without hurting quality, so he expects the same here.

These three belong to a different class. In Claude API cost work, free wins such as prompt caching and batch processing reduce spend without reducing output quality. From effort (the `output_config.effort` setting for thinking and tool-call depth) and budgets onward, through model choice and multi-model architectures, each lever gives up capability for a lower price. Each therefore needs validation on an eval, a fixed set of sample requests with an outcome check, and only one should change at a time. He splits the pull request, starts with effort if his model exposes it, runs the eval, and keeps or reverts that change before touching the next.